Correcting course early is the purpose of asking for a plan before work begins on a big pile of research. When a user wants a brief synthesized from a large folder, Anthropic's product guide for Claude Cowork recommends having Claude Cowork lay out its plan first, so that the user can redirect it at the outset. The recommendation is conditional on folder size; the guide gives it for large folders.